An IT administrator at a logistics company on the Enterprise plan gets a request from field supervisors. They run tasks with Claude at their desks and want to do the same from a browser or a phone while visiting depots.

The product in question is Claude Cowork, and its availability depends on both platform and plan. On desktop, Cowork is available on all paid plans: Pro, Max, Ultra, Team, and Enterprise. On web and mobile, it is available on Pro, Max, Ultra, and Team plans, with Team in beta. Enterprise plans get Cowork on web and mobile only when an owner enables it.

For this company, the administrator's step is to ask an owner of the Enterprise plan to enable Cowork on web and mobile. A partner firm on a Team plan would have it there in beta.